**Anyone on the internet could hit my Inference hooks URL. How do I tell Anthropic's calls from forgeries?**

Verify the signature. For each governed request, Anthropic sends an HTTPS `POST` to the AI security server endpoint that your Claude Enterprise organization configured, and the body carries the conversation transcript for your server to evaluate. Those requests are signed according to the [Standard Webhooks](https://www.standardwebhooks.com/) specification, which lets your server confirm that Anthropic was the sender.

Signing has a precondition: it applies once your organization generates its signing secret. Make sure that secret has been generated before your server starts depending on the signature check.